The `dsar-response` skill in Anthropic's privacy-legal plugin treats its acknowledgment and substantive letters for a Data Subject Access Request (DSAR) as externally facing deliverables, so neither carries the work-product header. Internal notes, logs and exemption analyses that accompany them are attorney work product; they are kept separate and do get the header. Both letters are drafts that a licensed attorney must review, edit and approve. The skill's reason is that sending commits the controller to a position, may waive exemptions and may start a regulator's clock.